**New to this. Where do I click to start a design system in Claude?**

There are two places. In any conversation, open the + menu in the message box, pick Design system, and then pick New design system. Or go to Settings > Design systems and use the New design system button there. That Settings page also lists every design system you're able to use. Design systems teach Claude your brand and are in beta on Pro, Max, Ultra, Team and Enterprise plans, with no access on Free. If the option is missing on Team or Enterprise, first check the owner-controlled Design systems template under Organization settings > Artifacts. On Enterprise it begins switched off.